**Q: Aren't Claude Code plugins basically just folders of skills? I'm wondering whether it's worth loading one through the Agent SDK.**

Skills are only one of four kinds of content. A plugin loaded through the Claude Agent SDK can include:

- **Skills**, capabilities that Claude invokes on its own when they are relevant.
- **Agents**, specialized subagents built for specific tasks.
- **Hooks**, event handlers that respond to tool use and to other events.
- **MCP servers**, integrations with external tools through the Model Context Protocol.

So if you want to give your agent sessions a dedicated subagent, react whenever a tool is used, or connect an outside tool, a plugin can carry that too. You load it by listing its local directory in the SDK's `plugins` option.